**Sample infrastructure ticket: a GKE cluster for self-hosted Claude Managed Agents**

*Summary.* We plan to take an empty Google Kubernetes Engine (GKE) cluster to a first Claude Managed Agents session that runs a tool in a sandbox pod, the pod that each session gets for the agent's shell and file tools.

*Cluster requirements.*
- Kubernetes 1.30 or later.
- The Agent Sandbox add-on, which is the GKE form of the Agent Sandbox controller.
- A GKE Sandbox node pool, so that there are nodes running gVisor.
- Dataplane V2 or Calico, because the network plugin has to enforce NetworkPolicy.

*Database.* PostgreSQL 16 or later, reachable from this cluster.

*Access.* Please grant the installer cluster-admin rights or the equivalent. Namespaces, Roles, and a ClusterRoleBinding are all created along the way.

*Information to send back.* We need the address of the cluster's API endpoint. This install lets sandboxes reach the public internet, and that endpoint usually has a public address, so we will block it by listing it under `egress.clusterCIDRs` when we install the sandboxes. Run this with the real cluster name:

```bash
gcloud container clusters describe my-cluster --format 'value(endpoint)'
```

*Handled on our side.* The installer's machine will have `helm`, `kubectl`, `docker buildx`, `openssl`, and the `ant` CLI. We are asking our Anthropic account team for access to the release archive. Members of an organization that already has access can instead sign in to the Claude Console and switch to that organization. All commands will run from the extracted archive's top directory.

*If GKE isn't available.* Tell us early. The steps are the same on another kind of cluster, but the cluster prerequisites and a few chart values differ.